Annotating a PDF from Claude breaks down into five operations in one Claude marketplace plugin: creating, reading, updating, deleting and applying annotations. Each operation has its own tool, named `create_annotation`, `read_annotations`, `update_annotation`, `delete_annotation` and `apply_annotations` respectively. Together they form the annotation group among the 16 tools of the Nutrient PDF Editor plugin.